**I run our workplace giving program and need a shortlist of education charities. Does Claude have anything for that?**

The Benevity connector fits corporate giving research. It connects Claude to Benevity's database of verified nonprofit organizations and is available on Pro, Max, Ultra, Team, and Enterprise plans. A prompt for this kind of work looks like this:

```
Find verified nonprofits focused on STEM education for workplace giving programs
```

The profiles Claude retrieves include mission statements, program descriptions, and geographic focus, and the connector provides direct website links. Its role stops at research: you cannot donate through Claude, and donations are made by visiting the nonprofit's website directly.